**The expiry check on a Claude Tag identity token**

The expiry check rejects stale credentials. It applies to the identity token, the signed JWT that Claude Tag presents to systems connected through Federated agent access, and requires the `exp` claim to lie in the future. The verifier allows up to 60 seconds of clock skew when comparing `exp` with its own clock. Expiry is one of five required checks, along with signature, issuer, audience and subject.